**Q: Can a Claude Code hook tell which part of a file is being read, or only the filename?**

A `PreToolUse` hook matched on the `Read` tool can see both. Its `tool_input` carries `file_path`, the absolute path of the file to read, and two optional numbers that describe the range: `offset` is the line number where reading starts, and `limit` is how many lines to read. Both count lines, and because both are optional, your hook should handle calls that omit them.

```json
{
  "file_path": "/path/to/file.txt",
  "offset": 10,
  "limit": 50
}
```

That input asks for 50 lines starting at line 10. Claude Code expands `~` and relative paths in `file_path` before the hook runs, and on Windows the path uses backslashes.